Outbound traffic at a dental supply wholesaler passes through a forward proxy that the network team runs. The developer connecting the order system to Claude sees the install step fail and is about to request another credential.

For an MCP tunnel in Claude Enterprise, look at the proxy before the token. A forward proxy that removes the `anthropic-beta` header can break the tunnel's setup component, which logs `init failed` with the cause.

* **401:** Check the header first. If the proxy removes it, make the proxy pass it. If it doesn't, run setup with a new token.
* **404 with a message other than `Tunnel not found`:** Check that any forward proxy passes the header, and use images that passed release verification.

Once the proxy is corrected, run setup again.